Channels, direct messages and shared files in a Slack workspace often hold the background a person needs for a question or a research project. Claude can search all three to find that context when Slack has been connected to the Claude apps. Anthropic announced this connection on October 1, 2025, and the feature that provides it is the Slack connector.